**Q: A colleague told me that once a Managed Agents agent has its model and system prompt, every session is stuck with them. True?**

Only half of that is right. In Claude Managed Agents, `model`, `system` and `tools` are set on the agent object, which in Python you create with `client.beta.agents.create`. A session that simply references the agent runs with those settings.

A session can still override them. To do so, it passes the `agent_with_overrides` form of the `agent` parameter when it is created. The override applies to that session only, so other sessions on the same agent don't pick it up. The agent must still exist beforehand, because overrides do not remove the requirement to call `agents.create()` first.